Two identical weekend runs, two different bills: a used-bookstore chain has Claude write shelf blurbs through the Message Batches API, each request starting with the same style guide marked for reuse, and the savings shift from run to run.

Nothing is necessarily broken. Prompt caching, which lets the API resume from a processed prompt prefix marked with `cache_control`, does work with Message Batches API requests. A cache hit, meaning a request that reads the prefix from the cache, is provided on a best-effort basis there, because asynchronous batch requests can be processed concurrently and in any order. The chain's cost estimate should not assume that every request hits. The 1-hour cache can raise the hit count, especially when a single-request batch writes the shared prefix first and the other requests follow once it completes.